The types in the Anthropic C# SDK are designed around the documented Claude API, to make those calls convenient from .NET code. They aren't the boundary of what the SDK can work with. Two further categories are supported as well: parts of the API that are undocumented, and parts that the SDK doesn't support yet.